**Layout of the agent view screen**

Agent view, which `claude agents` opens in Claude Code, starts with a line at the top that counts the sessions awaiting input, working, and completed. Below it, sessions are grouped under Needs input, Working, and Completed. Each row gives the session's name, its latest status or question, and a time. The bottom of the screen holds an input for describing a new task and a row of keyboard hints. Because the feature is in research preview, this interface may change.